**The handler's return pair in the Go tool runner**

`(anthropic.BetaToolResultBlockParamContentUnion, error)` is the return signature of a handler, the function that carries out a tool call under the Anthropic Go SDK's beta tool runner for Claude. For a text result, the union's `OfText` field points to an `anthropic.BetaTextBlockParam` whose `Text` holds the string, and the error is `nil`. Note the `&`: `OfText` takes a pointer.

```go
return anthropic.BetaToolResultBlockParamContentUnion{
    OfText: &anthropic.BetaTextBlockParam{Text: "Order 1042 has shipped"},
}, nil
```